Between shifts, a nurse wants to check which apps and websites her two children's iPhones allow, and to adjust one of them by simply asking in a chat. The Tinyphone plugin from the Claude marketplace supports that. Tinyphone limits a kid's or a parent's iPhone to chosen apps, and its listing says a user can ask Claude to see or change four things on any phone: its mode, its apps, its websites and its Apple settings. She could ask Claude which apps her son's phone has and then ask for a change. If one of the phones goes missing, she can also ask Claude to find it. Tinyphone for Mac on macOS 27 is required, and managing more than one phone needs Tinyphone Pro, a single payment.